A home-brewing helper in Rust keeps its chat history by gluing the earlier question and answer into one long string before each new request. Its author would prefer real turns, so that "Would a lager yeast work too?" follows from the previous reply.

Message params in Anthropic's Rust SDK (in beta) have `add_message`, which accepts the message Claude returned as well as a fresh user message:

```rust
let params = MessageCreateParams::new(
    "claude-opus-5-6",
    [MessageParam::user("Suggest a yeast for a pale ale.")],
    16000,
);
let message = client.messages().create(&params).await?;

let params = params
    .add_message(message)
    .add_message(MessageParam::user("Would a lager yeast work too?"));
let message = client.messages().create(&params).await?;
```

Here `client` comes from `Client::from_env()?`. The helper should inspect each reply first, since three kinds don't belong in the history: one that is empty, one that was refused, and one cut off in a tool call.